**Q: I use Alacritty on one machine and Warp on another. Does Claude Code's terminal setup command know about them? Also, can I switch off the code coloring?**

Yes on both counts, as of Claude Code 2.0.74 (December 19, 2025). That release added `/terminal-setup` support for four terminals: Kitty, Alacritty, Zed and Warp. Your two are both on that list.

The coloring you mean is syntax highlighting. Version 2.0.74 added a ctrl+t shortcut inside the `/theme` command that toggles syntax highlighting on or off. Run `/theme`, then press ctrl+t to flip it. The same release also added syntax highlighting info to the theme picker.